Only part of a cached Claude API prompt is billed at full price: the uncached piece, which in a well-cached loop is whatever comes after the final cache breakpoint. That piece can stay small no matter how long a session runs. A long-running agent may show around 4K of it after hours of activity, with the rest of its prompt coming from the cache. The field holding this uncached count is `usage.input_tokens`, and reading it as the full prompt size is a mistake.